Two colleagues at an online bazaar split the review queue: one checks seller listings, the other reads customer comments. They want worked examples of automated policy checks that resemble their own content, since neither handles ads.

The Claude Cookbook guide "Content policy enforcement with Claude" runs its Python pipeline on two domains besides `ad_creatives`:

- `product_listings` covers third-party marketplace listings: counterfeit signals, medical claims, off-platform payment, and seller-tier and regional rules.
- `ugc` covers community comments and reviews: harassment, PII, spam, and surface-scoped profanity rules.

In the guide's run, `product_listings` had 9 rules and blocked a sample Rolex listed at $89 as "authentic". `ugc` had 7 rules and blocked a personal attack on an author.

All companies, brands and policies in these domains are synthetic. The rules only illustrate the pattern and should not be used as compliance guidance.